Suppose a Messages API application turns thinking off, forces a particular tool call, or rewrites earlier conversation turns. Pointing it at Claude Sonnet 5.6 removes the ability to disable thinking and produces errors for the forced call and the edited turns. When these are the biggest differences and each token also costs more after the switch, the migration in question is the one from Claude Haiku 5.5, identified as `claude-haiku-5-5`.